**Windows path and signer for the Claude Desktop 3P agent helper?**

If you deployed Claude Desktop on third-party (3P) with the standard Windows installer, the agent helper, which is the binary that runs chats, tasks, and Code sessions, is located at:

```
%LOCALAPPDATA%\Claude-3p\claude-code\<version>\<build-id>\claude.exe
```

It has an Authenticode signature, and the publisher is `Anthropic, PBC`. The `<build-id>` portion is a 12-character folder name that changes with each build of the helper. This location applies to the standard installer; the Windows offline installer keeps the helper inside the installed app package.